Hannah manages a mobile team that has just taken on a junior developer and an outside contractor. She wants their pull requests reviewed automatically, and nobody else's.

With Claude Code Action, the workflow triggers on `pull_request` with `types: [opened, synchronize]`, and a job-level `if:` condition compares `github.event.pull_request.user.login`, the PR author's username, to chosen names joined with `||`:

```yaml
on:
  pull_request:
    types: [opened, synchronize]

jobs:
  review-by-author:
    if: |
      github.event.pull_request.user.login == 'developer1' ||
      github.event.pull_request.user.login == 'external-contributor'
    steps:
      - uses: anthropics/claude-code-action@v1
        with:
          prompt: |
            Please provide a thorough review of this pull request.
          anthropic_api_key: ${{ secrets.ANTHROPIC_API_KEY }}
```

Hannah replaces the two usernames with real ones. The action's documentation points to `examples/pr-review-filtered-authors.yml` and recommends this setup for PRs from new team members, external contributors, or developers who need extra guidance. Pull requests from forks are skipped unless `allow_fork_prs` is `true`.